# Worked Example: Repairing a Claude Skill's Frontmatter

A Claude skill is uploaded as a folder containing a file named SKILL.md, whose frontmatter is a block of YAML holding fields such as `name` and `description`. This example applies three fixes from the troubleshooting chapter of Anthropic's "The Complete Guide to Building Skills for Claude" to one faulty header.

An author begins with this:

```yaml
name: My Cool Skill
description: "Does things
```

**First repair: formatting.** The guide traces the upload error "Invalid frontmatter" to a YAML formatting issue and lists two common mistakes, both present here. No `---` delimiters surround the fields, and the quotation mark in the description is never closed.

**Second repair: the name.** Spaces or capital letters in a name produce the error "Invalid skill name." The guide marks `My Cool Skill` as wrong and `my-cool-skill` as correct.

With both problems fixed, the header sits between an opening and a closing `---` line:

```yaml
---
name: my-cool-skill
description: Does things
---
```

**Third repair: the description.** A well-formed header can still belong to a skill that never loads automatically. For that symptom, the guide says to revise the description field and offers three checks:

1. Is the wording too generic? The guide's example of a description that won't work is "Helps with projects."
2. Does it contain trigger phrases that users would actually say?
3. Where file types are relevant, does it mention them?

Measured against that list, `Does things` names no task, no user phrase and no file type, so the author's next edit is to rewrite it around what the skill is for.